Warp's coding agent harness is not limited to Warp's platform for cloud software factories. The product's Claude Marketplace listing says the harness is also available in two other places: Warp's AI-native terminal and its Agent CLI. Warp is listed on the marketplace under Agentic Infrastructure with the label "Powered by Claude".